**Building a cost spreadsheet for Claude Platform on AWS. Is there a platform-specific pricing term I should look up before filling in numbers?**

Yes: the Claude Consumption Unit. Pricing for Claude Platform on AWS, the Anthropic-operated Claude platform accessed through an AWS account, involves Claude Consumption Unit rates. Anthropic's pricing page has a part devoted to this platform that covers them:

https://platform.claude.com/docs/en/about-claude/pricing#claude-platform-on-aws-pricing

Take your spreadsheet figures from there. Billing runs through AWS Marketplace. If you negotiated a discount or private offer on Amazon Bedrock, leave it out of the estimate until your Anthropic account representative sets up terms for Claude Platform on AWS, because such deals don't transfer automatically.